Rafael, an administrator at an architecture practice, bundles several skills into one plugin with a brand-new name. The upload still fails with a conflict, which puzzles him.

He called Create Plugin in the Plugins API (`POST /v1/organizations/plugins`) without `marketplace_id`, so the Plugin was going into the organization's library marketplace. A Plugin headed there is refused with HTTP 409 and `error_code` `skill_name_taken` when one of its skills has the name of an organization skill that the Plugins API does not list. The clashing name is in `details.skill_name`. Rafael can either rename that skill in his files or remove the organization skill in claude.ai, and then upload again.

This API is for Claude Enterprise organizations only. Claude Platform (Claude Console) organizations and organizations with HIPAA readiness enabled do not have it.